An engineering manager, Oskar, opens a teammate's evaluation results and sees that every Claude response scored 10. He is about to announce that the new prompt is perfect.

He should read the scoring code first. His teammate followed the Python evaluation pipeline in the Claude Academy course "Claude with Amazon Bedrock", where `run_test_case`, the function that runs and grades one test case, begins with a fixed value:

```python
output = run_prompt(test_case)
# TODO - Grading
score = 10
```

`run_prompt` returns Claude's reply to the test case, but nothing here examines that reply. The hardcoded 10 is a placeholder that lets a developer test the overall pipeline structure before grading logic exists. It says nothing about whether Claude's outputs are correct, since a wrong answer receives 10 as well. The team's next step is building graders that evaluate the outputs, and Oskar's verdict on the prompt has to wait for them.